Every sprint at Kenji's scheduling-software company is booked solid with new features. Old code keeps getting slower, and any urgent request knocks the plan over. He asks how a team's time should be divided.

For most product teams, the roadmap-update skill in Anthropic's Product Management plugin describes a healthy allocation of capacity in three parts. Planned features take 70%; these are roadmap items that advance strategic goals. Technical health takes 20% and covers tech debt, reliability, performance and developer experience. The remaining 10% is unplanned, a buffer for urgent issues, quick wins and requests from other teams.

Under that split, Kenji's slow code has a share of its own, and surprise requests draw on the buffer. The numbers are not fixed for every team, since the skill says to adjust the ratios based on team context.